A freelance developer named Tomás wants to learn how to give an AI model live weather data. His client, however, may end up using a different chat application than the one on his laptop, and he worries that the beginner walkthrough he found locks him into a single app.

It does not. The "Build an MCP server" tutorial for the Model Context Protocol (MCP), docs version 2026-07-28, builds a simple weather server with two tools, `get_alerts` and `get_forecast`, and connects it to Claude for Desktop as the host, meaning the application that uses the server. Claude for Desktop was picked there only for simplicity. An MCP server can connect to any MCP client, so Tomás can follow the tutorial with Claude for Desktop now and attach the server to another client later. A separate guide covers building one's own client.